Picture a session that a client opened an hour after your backup, with files you haven't copied yet. If you rename the databases of your self-hosted Claude Managed Agents deployment on Kubernetes while components are still running, that session can lose its files. Avoid this with a full shutdown ahead of the rename. The dispatcher and the sandbox pods go first, one environment after another until all are covered. The servers follow. Only with all of them stopped do you carry out the database swap.